Inside the loop of a flaky-test-fixing bot sits a line that lowers a "tokens left" variable after each response from `claude-opus-5-6`. The bot also summarizes old messages now and then. Claude keeps reporting partial results long before the developer expected.

That variable feeds `remaining` in `task_budget`, the beta feature (header `task-budgets-2026-03-13`) that gives Claude an advisory token countdown for an agentic loop. It should not change on each request. The server already counts the messages present in the request, so lowering `remaining` while resending them under-reports the budget and makes Claude finish early.

The spent figure should be updated at one moment only: when the client replaces the message history through compaction. At that point the developer adds the usage of the messages just removed and recomputes `remaining` as `total` minus the spent figure. Between compactions the value stays fixed.